# Reading the Active Sessions List in Claude

A session is one device or browser that is logged in to a Claude account. Claude's session management gathers all current sessions into a single list, where the account holder can view and manage them. The feature supports account security: an entry the person does not recognize, or a device they have stopped using, can be terminated directly from the list.

Every entry carries up to four pieces of information.

**Device and browser.** This field names the browser and the operating system behind the session. A typical value is "Chrome on macOS".

**Location.** Claude derives this from the session's IP address. The result is an approximate geographic location rather than an exact position.

**Updated.** This field records when the session was last used or when it was modified by a policy change. Because two kinds of event can set it, a recent value does not always mean that someone used the device at that moment. In the updated Settings layout, the same field is labeled **Last active**.

**Current session.** This badge marks the session through which the person is using Claude right now.

Taken together, the fields describe a login from several angles. The device and browser field says what software is involved, the location says roughly where, the Updated or Last active value says when the session was last used or changed, and the badge separates the person's present session from the others.